**Letting one routine action through the permission checker**

Claude Tag's permission checker can stop an action that a team considers routine, such as deploying to staging from its Slack channel. To exempt that single action while all others stay under review, an admin adds an auto mode allow rule to the channel, workspace or organization scope. The exemption reaches all channels under that scope and removes in-the-moment approval for whatever the rule names, so the wording should be narrow.